**Q: Which methods does the Python SDK give me for an environment's work queue? I can't find anything on the environment object itself.**

Look one level down, at `client.beta.environments.work`, part of the beta namespace of the Anthropic Python SDK. It has eight methods: `retrieve`, `update`, `list`, `ack`, `heartbeat`, `poll`, `stats` and `stop`. Every one of them sits under the path `/v1/environments/{environment_id}/work`.

For reading and editing items, `retrieve` sends a GET to `/v1/environments/{environment_id}/work/{work_id}` and `update` sends a POST to that same path. Both hand back a `BetaSelfHostedWork`. To see several items, call `list(environment_id, **params)`, whose return type is `SyncPageCursor[BetaSelfHostedWork]`.

```python
item = client.beta.environments.work.retrieve(work_id, environment_id=environment_id)
items = client.beta.environments.work.list(environment_id)
```